The command-center rules in the Claude for Manufacturing plugin require a skill to say what was actually checked, by the call that checked it. If the call that ran was a registry search, the accurate report is "I searched the public MCP registry." A skill may not say "I checked your connector directory" or "three connectors are installed on this account" unless the account's own listing was queried in that run. Reporting a search of one place as a check of another is a false statement about the user's own systems, and users act on it.